Leila, an open-source maintainer, had Claude working in an isolated copy of her repository and worried that a stray git command could commit or reset in her main folder, where she had her own work in progress.

Claude Code's git-redirect check addresses that. When a session is isolated in a git worktree (started with `--worktree` but not `--tmux`, or moved with `EnterWorktree`), Claude Code reads the text of each Bash or Monitor command and blocks it when it can tell that git is being pointed at the main checkout. The redirects it recognizes are:

- `git -C`
- `--git-dir`
- a `GIT_DIR` or `GIT_WORK_TREE` variable
- a `cd` into the main checkout before git runs

The check relies on the command's text, so git run inside a script, or with a path computed at run time, can get past it. PowerShell commands get only the working-directory check.